**Questions a Go Developer Asks Before Building on Claude Platform**

*I am building an agent. Where do I start?*
Start with Claude Managed Agents, the default surface for agents on Claude Platform. Check availability first, because Managed Agents is not offered on every platform.

*My project is not an agent. It applies the same multi-step procedure to thousands of support tickets. Is Managed Agents still relevant?*
Yes. A large job that repeats one step across many items can be built on the Messages API, and Managed Agents is another way to build it. Two trade-offs come with that route. Managed Agents is in beta, and the files that the job works on must be uploaded, or a GitHub repository must be mounted.

*What if the work fans out, or calls for a team of agents?*
Managed Agents has dynamic workflows for those cases. In a dynamic workflow, many agents work through the pieces of a job in phases. Each agent in the run uses tokens, so the session needs a budget. A budget's amount is given in cents: "500" means $5.

*If I stay on the Messages API with the Anthropic Go SDK, must I write the tool use loop myself?*
No. The tool use loop is the cycle of running the tools that Claude calls and sending the results back until Claude gives a final response. The Go SDK's `BetaToolRunner`, used through the `toolrunner` package, handles it automatically. The runner is in beta, and it is recommended over a manual loop.

*Is a manual loop ever the better choice in Go?*
It fits when a person has to approve a tool call before it runs, or when you need custom logging or conditional execution.